A 404 error can appear when a platform's webhook handler receives `user_profile.program_status_updated` and tries to retrieve the profile that `data.user_profile_id` names. That response means the customer's user profile was deleted. For a platform offering Anthropic's Enterprise Frontier Safeguards (EFS), deleting the user profile is among the actions available when ending EFS for a customer, along with shifting traffic and taking off the eligibility mark. The organization webhooks that deliver this event exist only on Claude Platform.